A medical writer editing a competitive analysis has an hour to spot statements that lack support, and she wants a definite list of what cannot go unlinked.

The asset-comps writing style guide, kept in Anthropic's anthropics/life-sciences GitHub repository, names seven categories that must always be cited with an inline link:

- Quantitative data, such as patient numbers and efficacy metrics
- Clinical endpoints and results: response rates, mean changes, p-values
- Development status, meaning who is developing what and at what stage
- Publicly reported sales and market share
- Dates and timelines, such as approval years and trial completion estimates
- Patent numbers and expiry dates
- Safety data: adverse event rates, discontinuation rates, black box warnings

A discontinuation rate or patent expiry date with no link is something for her to flag.